Interns at a parking-meter payments company create practice repositories in the same GitHub organization that holds the main service. The lead developer wants Claude API access for the main service's Actions workflows and for nothing the interns spin up.

Access comes from Workload Identity Federation (WIF), where a federation rule compares claims in GitHub's identity token against its `match` block. The token's `sub` claim begins with `repo:<owner>/<repo>:`, so naming the repository in `subject_prefix` pins the rule to it:

```json
"match": {
  "subject_prefix": "repo:your-org/your-repo:*",
  "audience": "https://api.anthropic.com",
  "claims": {
    "ref": "refs/heads/main"
  }
}
```

With `repo:your-org/your-repo:*`, other repositories in the organization do not match. The wildcard still covers several event types from that repository, since `sub` can end in `ref:...`, `environment:...` or `pull_request`. The `ref` claim shown here keeps pull-request runs and feature branches out.